The year-end summary for a marina's berth-booking assistant counts 31 memory rebuilds, while the Java developer knows one ran every week. The older jobs were filed away each quarter, and now they seem to have vanished.

They are still there. Each rebuild is a dream, a Claude Managed Agents job (research preview, Claude API) that creates a reorganized memory store. Default list responses exclude archived dreams, which explains the short count. To bring them back into the results, set the include-archived option to `true` on the list call. Its name is `includeArchived` in Java and PHP, `IncludeArchived` in C# and Go, and `include_archived` otherwise.

A known ID needs no option at all, because an archived dream remains readable by ID. In the Python SDK, `client.beta.dreams.retrieve(dream.id)` fetches it, where `dream.id` is the archived dream's ID.